**Q: Go SDK, Claude refusal fallback, no streaming. Which identifiers, and what happens when the backup model errors?**

A: Everything lives under `betafallback`. The middleware for client-side refusal fallback (beta) is `betafallback.BetaRefusalFallbackMiddleware()`. Create the state and pass it as follows:

```go
state := &betafallback.BetaFallbackState{}
opt := betafallback.WithBetaFallbackState(state)
```

If a non-streaming retry on a fallback model returns an error, the Go SDK raises it instead of advancing to the next entry. There's a single exception. When the error is a 400 and the retry had a credit token, the middleware first sends that retry once more with the token left off. Errors other than a 400, and retries that had no token, don't get the second attempt.